**Reading a model's lifecycle: Claude Opus 5**

Claude Opus 5, called on the Claude API with the model ID `claude-opus-5`, was released on July 24, 2026. Its status is Active (legacy): the model is still available, but a newer model, Claude Opus 5.6, is now the current Opus model. Developers who use Claude Opus 5 should consider migrating to Claude Opus 5.6.

The retirement date for Claude Opus 5 is a lower bound, not a fixed appointment. The model will be retired no sooner than July 24, 2027, one year after its release.

Two other dates describe what the model knows. The reliable knowledge cutoff is the date through which a model's knowledge is most extensive and reliable. For Claude Opus 5 it is May 2026, and the training data cutoff is also May 2026. Claude Opus 5.6 has a later reliable knowledge cutoff, October 2026.

A migration changes the price and the thinking defaults as well. Claude Opus 5 costs $5 per million input tokens and $25 per million output tokens, while Claude Opus 5.6 costs $4 and $20. Both models use adaptive thinking, in which the model decides how much to think and the effort parameter steers that decision. On the Claude API, effort defaults to `high` for Claude Opus 5 and to `medium` for Claude Opus 5.6, whose adaptive thinking is always on. Adaptive thinking is distinct from extended thinking, the manual `budget_tokens` mode found on earlier models.

The size limits stay the same across the move. Each model has a context window of 1M tokens and a maximum output of 128K tokens on the synchronous Messages API.